**Briefing: Lawtern skills for litigation teams**

*Subject.* Lawtern is a plugin for Claude, listed in the Claude marketplace, that covers Polish and EU law. Four of its skills bear on contested matters. According to its listing, answers are informational and do not constitute legal advice.

*Case work.* Proceedings before courts and before authorities under Polish law belong to `spory`. The skill supports analysis of a statement of claim or pleading and an assessment of chances. Among the filings it covers are the response to a claim, the reply, the objection, the appeal and the statement of claim itself. A chronology of the case file is also in scope, and this extends to criminal files.

*Dates and amounts.* Calculations are the job of `terminy`, which uses Lawtern's calculators. It determines when civil and procedural deadlines end, including cases involving e-Doręczenia, PUE ZUS and the information portal. Limitation periods, statutory interest and interest for delay are calculated there as well.

*Authority.* For court rulings, `orzecznictwo` researches three bodies of case law: that of Polish courts, of the Court of Justice of the EU (TSUE) and of the European Court of Human Rights (ETPCz). A team can draw from it material for a pleading, the state of the case law, arguments on both sides of a thesis and summaries of judgments. It checks case reference numbers too.

*Final text.* The `redakcja` skill edits Polish legal texts for language, style and form according to Lawtern's editing rules. Pleadings are covered, as are letters to ZUS, offices and other authorities, opinions, contracts, settlements, terms and regulations, and clauses.